**Q: Our Java router strips Claude Fable 5.2 thinking blocks by hand before passing a turn to another model, so we aren't charged for them. Is that necessary?**

No. Keep sending the whole conversation when you switch from Claude Fable 5.2 to another model and back. The Claude API drops the thinking blocks that the receiving model can't read, doesn't bill them, and lets the request succeed.

To see what was removed, send the `thinking-binding-controls-2026-08-01` beta header. The response then lists each dropped block in a top-level array, whose name depends on the SDK language:

| Where | Name |
| --- | --- |
| API response | `input_transformations` |
| Java, PHP | `inputTransformations` |
| C#, Go | `InputTransformations` |

Your Java code reads `inputTransformations`.